Picking a field out of an error response, or changing how that response is formatted, uses dedicated flags in Claude Platform's `ant` CLI. The counterpart of `--transform` for errors is `--transform-error`, and the counterpart of `--format` is `--format-error`. If you asked for one field of an error and saw the full response body, a likely explanation is that `--transform-error` found no match, since the CLI prints the whole body in that case.